Turn after turn failing for default-toolset agents, right after web tools were switched on, is a symptom worth tracing to the model gateway on a self-hosted Claude Managed Agents server. A gateway that doesn't accept the two web tool definitions causes exactly this outcome for those agents. What the server needs is a gateway that passes the `web_search` and `web_fetch` definitions along unmodified to a provider that can run them, which its owner can confirm.